Logins for Claude are working at a refugee resettlement agency, and Amara, the office administrator, wonders what comes next. Her instinct is to email all staff at once and hope that some of them reply with opinions.

The Claude for nonprofits admin guide describes a more focused step. After technical setup comes Activation, the second phase, devoted to first users and early wins. Its recommended actions include creating shared projects, uploading Claude documentation, and recruiting 3–5 champion team members who give feedback on the pilot.

Amara sets up shared projects in Claude and uploads the documentation. She then invites four colleagues, among them a caseworker and a volunteer coordinator, to act as champions. Four falls within the suggested range of three to five, and their feedback is what she collects during the pilot.